List Connectors (`GET /v1/organizations/connectors`) in the Claude Connectors API accepts two kinds of credential. One is an Admin API key carrying either the `read:connectors` scope or the `read:org_audit` scope. The other is a Compliance Access Key carrying the `read:compliance_org_data` scope, which is accepted only while the Compliance API is enabled. The endpoint is in beta and limited to Claude Enterprise organizations.